**When tools have to run on your own infrastructure**

Some teams need an agent's tools to execute on infrastructure that they control. That requirement is the one exception to the default placement advice for Claude Managed Agents, which is in beta, and it calls for a self-hosted sandbox. The choice decides who secures the sandbox: self-hosting puts that work on your team, while cloud hosting leaves it with Anthropic. Without such a requirement, the recommended choice is the cloud sandbox.